To keep its history tidy, a helpdesk agent built on the Claude API rebuilds each assistant message by hand. It copies over the order-lookup call and discards everything else before posting the lookup's result.

With thinking on, that cleanup throws away something Claude needs. Returning a tool result makes Claude continue the same response, so it depends on the reasoning that produced the call. That reasoning travels in `thinking` and `redacted_thinking` blocks.

The agent should append the assistant message exactly as it arrived: whole, unedited, and with every `thinking` and `redacted_thinking` block in its original position. The user message with the `tool_result` comes after it. Sent this way, Claude picks up from its own reasoning. A team that would rather not manage this can use the tool runner, which sends the blocks back automatically.